"Where do we even begin?" asks the engineering lead of a freight brokerage, whose team has approval to automate part of its dispatch work with AI and is split between building something small and building everything at once.

Anthropic's advice, in its guide "Building effective AI agents", has three parts. Start with single agents, meaning one agent on a focused task, to prove ROI (return on investment). Build observable systems from day one, so the team can see what the system is doing. Then evolve the architecture based on what the data shows. For the brokerage, that means one agent first, with observability in place at launch and later design changes driven by the data. The guide says teams will see the best results this way, and it claims that organizations taking this measured approach "consistently outperform those that over-engineer right out of the gate."